A sailing club's regatta app needs the standings spreadsheet that Claude builds after each race. Its developer currently has Claude print the file as encoded text and decodes that text on the server. The code execution tool has a proper route for generated files. Every Bash call gets a new, empty directory called `$OUTPUT_DIR`, and the `content` list of the `bash_code_execution_result` has one entry for each file the command left at its top level. The `file_id` in an entry is what the app uses to retrieve that file with the Files API.

```bash
python /tmp/standings.py && cp /tmp/standings.xlsx "$OUTPUT_DIR/" && ls "$OUTPUT_DIR"
```

Files written elsewhere stay in the container and get no entry. Claude doesn't receive the `content` list, so the `ls` output is its confirmation of the capture.